**Q: I asked the AI about a buggy function hoping it would fix it, and it handed me a list of recommendations instead. How do I get it to make the edit?**

Be explicit about the action you want taken. Anthropic's guide "Best practices for prompt engineering for 2026" (November 10, 2025) lists this situation among its common prompt issues: the AI suggests changes when you wanted implementation. Its recommended fix is a change of wording. Instead of this:

```
Can you suggest changes?
```

write this:

```
Change this function
```

The first phrasing asks for suggestions, and the second names the edit as the thing to do. It fits the guide's broader advice to lead with direct action verbs such as "Write," "Analyze," "Generate" and "Create."